Who uses Claude through your Azure setup decides how the link to Anthropic gets made. If your own customers use Claude through a product that you run on Claude in Microsoft Foundry, leave the Azure subscription unlinked on your side. Your Anthropic account team links your Foundry organization in its place. This is one of the cases in which the connection is made in another way than the self-service steps for a linked cloud account (a cloud account that you've proved you administer so that Anthropic programs can apply there).